**Q: What was Brendan MacLean's core idea for getting Claude productive on Skyline?**

Treat it like a trainee. MacLean, principal developer of the open source protein analysis software Skyline, had onboarded dozens of undergrads, grad students and postdocs to the MacCoss Lab. His browser sessions with Claude.ai started from scratch each time, which was the experience he knew from new developers. In his words: "I could introduce Claude through Claude Code to my large project as I would a trainee developer: by explaining enough to achieve a successful limited project and produce improved context for the next iteration." Each limited project therefore had two outputs: the finished work and better recorded context for the next round.